**Q: Were the two Custom Universe founders already longtime collaborators before the hackathon?**

No, Jake Stevens and Mauricio Pereira met at the Claude Opus 4.8 Build Day hackathon itself, where Custom Universe took third place. Stevens is a computer-vision graduate of the Rochester Institute of Technology (RIT) and runs Luminal, a startup focused on speeding up AI models. The scene builder began as a side project he had wanted to try. Pereira is an MIT robotics graduate who runs Coat Robotics. He brought a problem he knew firsthand: robotics still lacks training data, and synthetic environments are hard to build.